# Troubleshooting null and zero values in List User Activity

This entry covers `GET /v1/organizations/analytics/users`, the per-user analytics endpoint for organizations on a Claude Enterprise plan, called with an API key that has the `read:analytics` scope.

**`claude_apps_tagged_request_count` is null.** The field counts a user's requests to Claude models that ran under a tag, across all products. A request in a project counts when the project has a tag, and any other request counts when its chat or session has one. Five conditions produce null:

- Tags aren't available to the organization.
- The date range is over 31 days.
- Rows are grouped.
- The request filters by `rbac_group_id` or `project_id`.
- The counts can't be read.

A value that rises between two calls is expected, because a recent day's count can still grow.

**`connector_file_download_count` or `connector_file_upload_count` is null.** Either field is null if the organization has a customer-managed encryption key, if the row is filtered by project, if no covered day was measured, or if the value cannot be read for the request. Counting starts on 2026-12-14, and a range that begins earlier covers only the days since.

**`artifacts_created_count` is 0.** Check the dates first. In both `claude_code_metrics.core_metrics` and `cowork_metrics`, counting starts on 2026-08-17 and earlier days report 0. Each artifact counts once, on the day a session first saves it, and range totals are exact.

**A distinct count in `chat_metrics` is null.** The fields `distinct_conversation_count`, `distinct_projects_used_count`, `distinct_shared_artifacts_viewed_count`, `distinct_skills_used_count`, `distinct_connectors_used_count` and `distinct_files_uploaded_count` become null on aggregated rows where a distinct count cannot be computed. In date-range mode they are approximate, typically within 2%.